**Q: I'm new to skills in Claude Code. When one runs, can I see what it's doing? And is there any logic to which skills get suggested first?**

Both points were improved in Claude Code 2.1.0, released on January 7, 2026. For visibility, that version made skills show progress while executing: tool uses were displayed as they happened, so you could follow the skill's work during the run. For ordering, it changed skill suggestions to prioritize the skills you have used recently and the ones you use frequently. You need version 2.1.0 or later to get these two improvements, and `claude --version` prints the version you have installed.